Logs from an agent on the Claude API may show that, after one setting was adjusted, both the tokens per call and the number of calls per task have moved. The two shifts can share a cause. In a loop, the control for how many tokens the model spends usually alters the call count too. That control is effort, and the change in call count is usual rather than guaranteed.